**Q: What does the stop reason `requires_action` tell me on a Claude Managed Agents idle event, and should my PHP loop close the stream on it?**

Leave the stream open. A `session.status_idle` event whose `$event->stopReason->type` is `requires_action` means the session is waiting on you. Keep streaming, and answer each call at its own event, such as the `agent.tool_use` event that was marked `ask`. An idle event with any other stop reason ends the loop, and `$stream->close()` follows it:

```php
foreach ($stream as $event) {
    // answer paused calls here, as their events arrive
    if ($event->type === 'session.status_idle' && $event->stopReason->type !== 'requires_action') {
        break;
    }
}
$stream->close();
```

A loop that breaks on every idle event would quit while the session is still waiting for a response from your code.